An aquarium's education team has Claude build worksheets and slide decks in claude.ai, and a small Python tool copies them to a shared drive. Some deliverables from chats that continued in a session in the cloud never arrive, because the tool looks in one list only.

On an assistant message from the Compliance API's Get chat messages endpoint, Claude's files can sit in two arrays. `generated_files` holds files created through tool use during the conversation, such as PDFs, spreadsheets or slide decks. `files` can also include files that Claude gave the user from a session in the cloud. The tool should read both, noting the array so that each download goes to the matching content endpoint:

```python
if msg["role"] == "assistant":
    for key in ("generated_files", "files"):
        for f in msg.get(key) or []:
            queue.append((key, f["id"]))
```

The endpoint needs Claude Enterprise and a Compliance Access Key with `read:compliance_user_data`.